Reviewing a junior colleague's pull request, Fatoumata notices that the tools on their Python MCP (Model Context Protocol) server are labelled inconsistently. Some run words together with capital letters, and some are bare nouns that don't say what happens when they are called. She wants a rule she can cite in her review comment.

The Python MCP Server Implementation Guide, in the mcp-builder skill of Anthropic's anthropics/skills repository, recommends snake_case tool names (lowercase words joined by underscores) that are clear and action-oriented. Its examples are "search_users", "create_project" and "get_channel_info". Each one opens with a verb and then names what it acts on. With FastMCP, the MCP Python SDK's server framework, the name goes in the `name` argument of the `@mcp.tool` decorator:

```python
@mcp.tool(name="search_users", annotations={...})
```